**Image formats in Claude Agent SDK tool results**

An `image` block returned by a custom tool takes one of two routes depending on its type. PNG, JPEG, GIF, and WebP images reach Claude as visual input. An image of any other type is saved to disk, and Claude receives its file path as text instead. The block declares its format in the required `mimeType` field, with values such as `image/png` or `image/webp`.